**Does `client.beta.files.download` want a name or an ID, and do I write the bytes out myself with `open()`?**

Give it the ID. In Anthropic's Python SDK, the beta method returns a content object that saves itself: call `write_to_file` with the local destination. Here `f` is a downloadable entry from a Claude Managed Agents session's file list, and `out_dir` is a folder you already created:

```python
file_content = client.beta.files.download(f.id)
out_path = os.path.join(out_dir, f.id)
file_content.write_to_file(out_path)
```

Notice that `f.id` appears twice, once to fetch and once to name the local copy. For session files, `f.filename` is untrusted, so it must never go into `out_path`, even though a readable name is tempting.